# Troubleshooting the Python Agent SDK: setup and `query()` calls

### `pip install` stops with `error: externally-managed-environment`

The command ran against system Python, which recent Debian, Ubuntu, and Homebrew Python installs refuse. Put the `claude-agent-sdk` package in a virtual environment instead: run `python3 -m venv .venv`, activate it with `source .venv/bin/activate`, and then run `pip install claude-agent-sdk`.

### `NotRequired` cannot be imported from `typing`

Check the interpreter version. This import is used when a TypedDict class serves as the input schema for the SDK's `tool()` decorator, where `NotRequired` keys are left out of the schema's `required` list. Python 3.10's `typing` has no `NotRequired`. On 3.10, take both names from `typing_extensions`, which the SDK installs for that version:

```python
from typing_extensions import NotRequired, TypedDict
```

Python 3.11 and later import both from `typing`.

### `query("Create a Python web server")` is rejected

The function is declared as `async def query(*, prompt, options=None, transport=None)`, and the `*` rules out positional arguments. Write `query(prompt="Create a Python web server")`. `prompt` takes a string, or an `AsyncIterable[dict]` for streaming mode. The other two may be omitted: `options` falls back to `ClaudeAgentOptions()`, and `transport` is only for supplying a custom `Transport` that communicates with the CLI process. Consume the result with `async for`, since it is an async iterator of messages.

### A second `query()` call knows nothing of the first

That is the default: every call starts a new conversation. To carry on from an earlier one, pass `resume` or `continue_conversation=True` in the options:

```python
options = ClaudeAgentOptions(continue_conversation=True)
```

The alternative is the `ClaudeSDKClient` class, which continues the chat automatically.